A veterinary appointment assistant shipped with a cost forecast built on Anthropic's benchmark percentages. The actual Claude API bill came in at a different figure, and the developer suspects a bug.

A gap of this kind is expected. Anthropic's published cost-and-intelligence numbers reflect list prices at the time of measurement, and they drift as models and prices change. Properties of the workload move them too: the escalation rate (how often a smaller model consults a stronger one), how cleanly tasks split into parts, and transcript length. Appointment chats can differ from a benchmark on all three.

The remedy is to measure on the product's own workload. The developer pulls a few tasks from production logs, weighted like real traffic, writes an outcome check for each, and records cost per task beside the score. Keeping that suite running shows when a model release or price change shifts the result.